`coverage.inventoryFallback`, when set in a Claude Security plugin scan, means the inventory's partition of the code into components was not used and the whole tree was read as one component. The plugin's report spec describes that result as complete, but coarser. The field records one of three reasons: `"incomplete-partition"`, when the inventory's answer would have credited coverage it never named; `"inventory-failed"`, when it did not answer; or `"empty-partition"`, when it answered with nothing.